A desktop note-taking app has a "Save a copy" menu item. Given the ID of a text file held on Claude Platform, it should write that file to the user's disk, and the developer needs the exact sequence in Node.js.

The Files API handles the fetch, and three lines of TypeScript complete the job: download by file ID, convert the response to a buffer, then write the buffer.

```typescript
import Anthropic from "@anthropic-ai/sdk";
import fs from "fs";

const client = new Anthropic();

const response = await client.files.download("file_011CNha8iCJcU1wXNR6q4V8w");
const content = Buffer.from(await response.arrayBuffer());
await fs.promises.writeFile("output.txt", content);
```

The middle line matters because `client.files.download` returns a response object whose content comes from `arrayBuffer()`. The app swaps `"output.txt"` for the path the user chose. No beta header is sent, SDK 0.119.0 or later is required, and the Files API isn't available on Amazon Bedrock or Google Vertex AI.